**"cannot contain null bytes" in Claude Code file tools**

The Claude Code error `cannot contain null bytes` comes from six tools: Read, Write, Edit, NotebookEdit, Glob and Grep. Each checks its path or pattern argument for a null byte, which file systems and search tools can't accept. The message names the tool and the argument:

```text
Read file_path cannot contain null bytes (\0). Remove the null byte and try again.
```

The call fails, the error goes back to Claude as the tool's result, and the turn continues. Nothing is required from the user.